# Worked Example: Integrating 10x v3, Smart-seq2 and Drop-seq Data

This example uses `integrate_cross_system`, the complete pipeline function in the sysVI reference of the scvi-tools skill (bio-research plugin, anthropics/knowledge-work-plugins). Each sequencing technology is treated as one "system".

The function expects a dictionary that maps a system name to an AnnData object, and it hands back two things: the integrated AnnData and the trained model.

```python
adatas = {
    "10x_v3": sc.read_h5ad("10x_v3_data.h5ad"),
    "Smart-seq2": sc.read_h5ad("smartseq_data.h5ad"),
    "Drop-seq": sc.read_h5ad("dropseq_data.h5ad")
}

adata_integrated, model = integrate_cross_system(adatas)

sc.pl.umap(adata_integrated, color=["system", "leiden"])
```

No other arguments are passed, so the defaults apply: `system_key="system"`, `batch_key="batch"`, `cell_type_key="cell_type"`, `n_top_genes=4000` and `n_latent=30`.

The UMAP can be plotted at once because the function has already computed it. Once training ends, it writes `model.get_latent_representation()` to `adata.obsm["X_integrated"]` and then calls `sc.pp.neighbors(adata, use_rep="X_integrated")`, `sc.tl.umap` and `sc.tl.leiden`.

For a fuller visual check, the reference draws three `sc.pl.umap` panels side by side. The first is colored by `system`, the second by `cell_type` and the third by the expression of a marker gene, which is `CD3D` in its example.

A numerical score comes from scib-metrics, which is pointed at the same `X_integrated` key. Here `adata` is the integrated object:

```python
from scib_metrics.benchmark import Benchmarker

bm = Benchmarker(
    adata,
    batch_key="system",
    label_key="cell_type",
    embedding_obsm_keys=["X_integrated"]
)

bm.benchmark()
```